Server-sent events are the delivery mechanism behind streaming on the Claude Messages API. With streaming enabled, the response reaches the application incrementally over these events, and the model can start sending before its full output is complete. An application can process each piece as it arrives, updating its user interface or carrying out other tasks in parallel, instead of receiving the whole response at once.